The engineering lead at a classifieds site likes the idea of generating moderation rules from the written policy, but he has one objection. If a generated rule refers to something that doesn't exist, who notices before it starts deciding on real posts? His current plan is to proofread every rule by hand.

The Claude Cookbook guide "Content policy enforcement with Claude" puts a check in code for this. In its Python file `pipeline.py`, the function `compile_policies` runs a repair loop. Claude compiles the policy into a JSON ruleset, and `validate_document`, a static checker in `engine.py`, inspects it against the extraction schema and the context schema. Any problems, such as an invented field, go back to Claude in a turn that asks it to fix only those problems. Hallucinated rules of this kind are caught by the validator instead of reaching the rule engine, the model-free code that issues verdicts.